A workspace ID can reach a C# platform client from the environment or from code. With the Anthropic C# SDK, the environment route uses `ANTHROPIC_GOOGLE_CLOUD_WORKSPACE_ID` for Claude Models on Google Cloud (Anthropic managed) and `ANTHROPIC_AWS_WORKSPACE_ID` for Claude Platform on AWS. In code, the property is named `WorkspaceId` in both cases, but the location differs: `AnthropicGoogleCloudClient` takes it through an optional `GoogleCloudClientOptions` value, whereas `AnthropicAwsClient` has it on the client object itself. Both clients are in beta.